**How to pick classes for a headless media app on the Zoom Video SDK for Linux**

An app that runs headless and injects its own audio and video into a session draws on four groups of classes in the Zoom Video SDK for Linux.

1. Start with the core. Session creation, callbacks and features belong to the main singleton, `IZoomVideoSDK`. Session events arrive through the callbacks of `IZoomVideoSDKDelegate`, session information comes from `IZoomVideoSDKSession`, and users are covered by `IZoomVideoSDKUser` (the user object) and `IZoomVideoSDKUserHelper` (user management).

2. Choose virtual devices. `IZoomVideoSDKVirtualAudioSpeaker` is the virtual speaker for headless use, and `IZoomVideoSDKVirtualAudioMic` is the virtual microphone for injecting audio. Injected video uses `IZoomVideoSDKVideoSource` and injected share content uses `IZoomVideoSDKShareSource`. Preprocessing uses `IZoomVideoSDKVideoSourcePreProcessor` for video and `IZoomVideoSDKSharePreprocessor` for share. The `ZoomVideoSDKSessionContext` structure has pointer fields for four of these:

```cpp
    IZoomVideoSDKVideoSource* externalVideoSource;
    IZoomVideoSDKVirtualAudioMic* virtualAudioMic;
    IZoomVideoSDKVirtualAudioSpeaker* virtualAudioSpeaker;
    IZoomVideoSDKVideoSourcePreProcessor* preProcessor;
```

3. Match a sender to each kind of raw data: `IZoomVideoSDKAudioSender` for audio, `IZoomVideoSDKVideoSender` for video and `IZoomVideoSDKShareSender` for share. Share audio has its own pair, the sender `IZoomVideoSDKShareAudioSender` and the share audio source class `IZoomVideoSDKShareAudioSource`.

4. Know the raw formats. `AudioRawData` handles audio as PCM, and `YUVRawDataI420` handles video as I420-format YUV. For YUV processing data there is `YUVProcessDataI420`, and the converter for I420 YUV is `IYUVRawDataI420Converter`.